A finance-minded engineering manager named Tobias approved moving his team's vulnerability scans to a cloud account. The first scan after the change finished green, but he wants evidence of where the model requests actually went, rather than trusting the edited workflow file.

The Claude Security Plugin's GitHub Action, which scans code for security vulnerabilities in pull requests or on a schedule, leaves that evidence in the run log. After a scan, this command checks the provider:

```bash
gh run view RUN_ID --log | grep -oE 'ALLOWED: [a-z0-9.-]+:[0-9]+'
```

Tobias replaces `RUN_ID` with the ID of the finished run. The command reads the log and prints the one host that model requests can reach, as a host name and port after `ALLOWED:`. That host tells him which provider the scan used.